# Worked example: restarting a cut relay between Claude Code sessions

Priya has three Claude Code sessions open on her laptop, and Claude in each has been passing cross-session messages (messages from one of her sessions to another). After a long exchange of replies, one session reports `Cross-session message was dropped at the recipient session's inbox`, names the recipient `uds:/tmp/cc-socks/13605.sock`, and ends with the reason `a relay loop between sessions was cut`.

**Reading the line.** The inbox of another session on this machine discarded the message, and Claude in that session never read it. Had several messages been lost, the same line could have covered them all, beginning with something like `Cross-session messages (12) were dropped`.

**Finding the recipient.** A socket address does not say which terminal window it belongs to. Priya runs this in each session:

```text
/status
```

She compares the `Peer address` row with the address in the report, and the session that matches is the one that missed the message.

**Interpreting the reason.** An inbox can give four reasons. Three concern volume or repetition: `its queue of undelivered peer messages was full`, `you sent faster than that session accepts` (a rate measured for one sender), and `it repeated your previous message` (an identical message went to that recipient shortly before). Priya's reason is the fourth. Her message continued a long chain of replies of the kind that can be cut off, such as a chain that includes a session beyond this machine.

**Recovering.** Priya types the next instruction into one of the sessions herself, asking Claude to send the other session the test results. A message that Claude sends in response to her own prompt begins a new chain, so it is not a continuation of the one that was cut.